**Smallest working Claude stream in PHP**

*First-day user:* I have a `$client` from the Anthropic PHP SDK and want a smoke test where Claude's words appear while they're generated. What's the least code that does it?

*Answer:* Two imports, one call and one loop. This version asks `claude-opus-5-6` for a haiku and needs SDK v0.5.0 or later, since older releases reject named parameters.

```php
use Anthropic\Messages\RawContentBlockDeltaEvent;
use Anthropic\Messages\TextDelta;

$stream = $client->messages->createStream(
    model: 'claude-opus-5-6',
    maxTokens: 64000,
    messages: [
        ['role' => 'user', 'content' => 'Write a haiku'],
    ],
);

foreach ($stream as $event) {
    if ($event instanceof RawContentBlockDeltaEvent && $event->delta instanceof TextDelta) {
        echo $event->delta->text;
    }
}
```

`createStream` returns something you iterate over, and the condition echoes only the events whose delta is text.